**A signature that reaches further than Bedrock**

A media-monitoring service runs most client traffic on Amazon Bedrock, with a few older clients still in workspaces on Claude Platform under an earlier no-retention arrangement. The admin is about to accept new terms for the Bedrock account and expects nothing else to change.

Check for Legacy ZDR first. When you set up zero data retention (ZDR) for end customers on Amazon Bedrock, the admin accepts the terms in an Anthropic organization. If that organization has Legacy ZDR and also serves end customers on Claude Platform, the acceptance turns on ZDR there as well, in every workspace without 30-day retention.

For this service, workspaces holding ineligible clients could gain ZDR the moment the admin accepts, although it may be offered only to eligible business customers. The team separates eligible from ineligible Claude Platform traffic first, and the admin accepts afterward.